**Q: I've got an agent on the Claude API with lookup tools plus a `write_file` tool. Claude often asks for a few at once. How do I decide what to run concurrently?**

Look at what each tool does. When one Claude response contains several `tool_use` blocks, calls that only read data and don't depend on each other are usually safe to run in parallel, and doing so lowers latency. Fetching the weather for two cities is a typical case.

Sequential execution might be the better choice when a tool has side effects, shares state with another call, or has to happen in a particular order. Your `write_file` tool changes things, so it is a candidate for running in sequence. The API allows a combination, so your independent lookups can run concurrently while the writes go one at a time.